Removing a connector from claude.ai and re-adding it addresses a stale connector cache. QuickDesign's skill documentation recommends this step for one particular problem with its MCP server: the connection appears to have been made, yet QuickDesign's tools do not show up. Its troubleshooting table pairs that cache explanation, given as the probable cause, with the symptom it calls "Tools missing after connect".